A speech researcher running a device trial plans to keep participants' saliva samples and voice recordings after the study ends, and he wonders what his protocol needs to say about that. Section 10.1.4, "Future Use of Stored Specimens and Data", of the FDA/NIH clinical protocol template addresses this case. The template ships as `FDA-Clinical-Protocol-Template.md` in the clinical-trial-protocol skill of Anthropic's anthropics/healthcare repository.

Its instruction applies if intended specimens or residual specimens are retained after the study is complete. In that case, the protocol should include the provisions for consent and the options available for the participant to agree to the future use of their specimens, images, audio or video recordings. The researcher therefore writes out how consent is obtained and which choices each participant is offered, covering the recordings as well as the samples.